A company that resells Claude API access runs a job every ten minutes to see whether Anthropic has acted against any customer. It checks user profiles, which tell Anthropic which end customer each request is for. The developer would prefer to be notified when something changes.

Organization webhooks in the Admin API provide that. They are in beta, use the `webhooks-2026-10-07` beta header, and were added on October 20, 2026. The `/v1/organizations/webhooks` endpoints register webhook endpoints for two event types:

1. Anthropic restricts or bans one of your organization's user profiles.
2. The restriction or ban ends.

The reseller can flag an account on the first event and clear the flag on the second. Access has to be requested, so the first step is to contact the company's Anthropic account team. After that, the developer registers the receiving endpoint.